Two partners run a pet grooming business. One signed off on the week's captions, and afterward a reworded version of one caption appeared in the draft. She wants to know which wording will be scheduled. Under the social-content-engine skill in Anthropic's Small Business plugin, the answer is the approved one. Among the checks Claude is told to make before staging a post (scheduling it without publishing), the skill requires that the caption be the approved caption and not a later edit that skipped Checkpoint 3, one of the skill's numbered checkpoints. The reworded version skipped that checkpoint, so it does not qualify for staging. In a HubSpot request, the `content.body` field accordingly carries the approved caption text:

```
"content": {
  "body": "<approved caption text>"
}
```